**Does a saved Access Transparency checkpoint survive a signing key change?**

An organization that stored a verified checkpoint from its Access Transparency transparency log (beta, read through Anthropic's Compliance API) can still verify it after a planned replacement of the signing key. The older keys are not dropped from the `log_keys` array at `GET /v1/compliance/transparency_log/keys`, and the incoming key is listed there ahead of its first signature. The switch itself happens at a particular checkpoint, after which the replacement signs and the replaced key stops. This cutover is what the log calls a rotation.